**`VIDEO_SDK_USER_NAME`**

`VIDEO_SDK_USER_NAME` gives the participant display name in a Unity app that uses the Zoom Video SDK. The Unity reference in the Zoom Plugin, a partner-built Claude plugin in anthropics/knowledge-work-plugins, classes it as a runtime value and says that it comes from the game or app profile identity. The other runtime entry in the same table is `VIDEO_SDK_SESSION_NAME`.